Claude in Microsoft Foundry does not use `inference_geo`. That Messages API parameter selects where inference runs on the first-party Claude API, Claude Platform on AWS and Claude Models on Google Cloud (Anthropic managed), but on Foundry it is not applicable. The alternative for deployments hosted on Azure is the US Data Zone Standard deployment type, which keeps inference within the United States.